# Troubleshooting failed calls to Get IP Allowlist

This entry covers errors from `GET /v1/organizations/ip_allowlist`, the beta Claude API endpoint that returns an organization's IP allowlist. Start with the HTTP status, then look at `error.details.error_code` in the response body, where the endpoint's specific codes appear.

## The call returns 404

There are two causes to check. The request may lack the required header `anthropic-beta: admin-ip-allowlist-2026-10-22`, or the organization may not be enabled for this beta. Confirm the header first, since it has to be present on every request.

Confirm eligibility as well. Claude Enterprise and Claude Console organizations can use the IP Allowlist API, while organizations managed through a cloud provider cannot.

## The call returns 403 with `ip_not_in_allowed_range`

This code means that the organization's allowlist is enforced and that the request came either from an address outside the list or from an unknown address. The allowlist applies to this endpoint too: while the list is enforced and holds a range, a caller outside it cannot read it. Send the request again from a listed address.

An `admin_access` setting of `any_address` does not change this result. That setting concerns where people who manage the list may open its settings page, where the page is available, and it grants API keys no exemption.

## Codes to handle

| `error.details.error_code` | HTTP status |
|---|---|
| `organization_type_not_supported` | 400 |
| `ip_not_in_allowed_range` | 403 |
| `sandbox_egress_restricted` | 403 |

Two codes share the 403 status, so the status alone does not identify the problem. The general HTTP errors that any method can return are also possible here.